**Why does the Claude button look wrong inside my nav bar?**

*I pasted the official HTML and CSS exactly, but in our header the button picks up different styling.*

Check your own style sheet first. A site rule such as one targeting `.nav a` can override the styles of the Claude Platform OAuth (beta) button, and the result no longer matches Anthropic's specified colors and sizes. The fix belongs in your rule: write it so that elements carrying the `claude-button` class are skipped. One way to do that:

```css
.nav a:not(.claude-button) {
  /* your navigation link styles */
}
```

Apply the same exclusion to any other rule of yours that reaches the button. Only size and the light or dark choice may change, for the sign-in and Linked billing buttons alike.